The `schema.json` file of the Model Context Protocol (MCP) specification was corrected in revision 2026-07-28. Its minimum, maximum and default fields became typed as `number`, in line with the TypeScript definition, where previously they had been limited to integers. The mismatch had come from running the schema generator with this option:

```
--defaultNumberType integer
```